Sensor readings from a vineyard get cleaned by a script that Claude drives one shell command at a time. The developer launches a fresh subprocess for every command, so after Claude changes into the `harvest` folder and exports a variable, the next command lands back in the starting directory with the variable missing.

With Claude Platform's bash tool, the application is expected to hold a single bash process open from one tool call to the next. That long-lived process is what carries state forward. The current working directory stays where the last command left it, environment variables remain set, and files written by an earlier command are available to later ones. The vineyard's fix is to start bash once and feed each command Claude requests into that same running process.